**Q: docker fails under Claude Code's Bash sandbox. Fix?**

Let the `docker` commands you need run outside the sandbox. Bash sandboxing limits the files and hosts that Claude's shell commands can reach, and the `sandbox.excludedCommands` list holds patterns for commands that skip it. Add a pattern covering only what you use, for example:

```
docker compose *
```

Two cautions apply. First, have Claude leave `cd` out of these commands, because a `cd` can keep the command sandboxed even though you added the pattern. Second, an excluded command can run with the same access to files and hosts that you have, so keep each pattern narrow rather than excluding more of `docker` than the task requires.